For a month, Leila has kept a spreadsheet in which she notes each day whether her automated data-quality check ran. As the analyst responsible for it, she wants a reliable record, but she keeps forgetting to fill in rows.

Claude Code Desktop already keeps that record. Her check is a local scheduled task, and the history on the task's detail page lists every past run. Skipped runs appear there too, so the days when nothing executed are visible alongside the days when the check ran.

Leila opens the **Code** tab, clicks **Scheduled** in the sidebar (**Routines** under the earlier name), and clicks her task. To look further back than the entries on screen, she clicks **Show more**, which loads older entries. Clicking a run's row in the **History** list opens the session that run started.